An account director wants a warning whenever serving a client starts eating too much of what that client pays. She can describe the rule in a sentence but can't build the automation herself.

Pelanor's Agent Composer was designed for requests like hers. Pelanor runs a cloud cost platform built on Claude, and Anthropic's case study described Agent Composer as launching in August. It lets customers define custom cost monitoring goals in plain English and has Claude create the complete automation. The case study gives two sample requests: “alert me if any customer’s costs exceed 30% of revenue” and “watch for new service adoption across engineering teams.” The first matches the director's need. Pelanor planned to use Claude Opus to create complex workflows and faster models like Haiku for real-time execution.